Sellers on a knitting-pattern marketplace upload dozens of patterns at once, and a Ruby worker asks Claude to write a blurb for each. The back-off handler reads `rescue Anthropic::RateLimitError`, and throttled uploads crash without ever backing off.

That bare name is a mistake. The Anthropic Ruby SDK keeps its exception classes in a dedicated errors namespace, `Anthropic::Errors`, so the handler for a 429 from the Claude API needs the full path:

```ruby
begin
  # Claude API call
rescue Anthropic::Errors::RateLimitError
  # 429: back off and retry
end
```

The namespace applies to the other Ruby classes too, such as `Anthropic::Errors::NotFoundError`. PHP is organized the same way, with `Anthropic\Core\Exceptions\RateLimitException`, and Java's classes, including `RateLimitException`, are in the package `com.anthropic.errors`. Retrying does not help when the 429 comes from a monthly spend cap.